**A note to whoever watches the risk detection inbox**

You now receive the emails that our self-hosted Claude Managed Agents server sends when risk detection, the feature that reviews agent sessions, flags something. A quiet inbox has several possible meanings, so here is how to read one.

An email about flagged sessions is due in a single situation: a daily check has found new high-risk sessions. These cases produce silence by design:

- **The check failed.** No email goes out. If a restart is what failed the daily check, the email waits for the next daily check.
- **The check hit the daily spend limit.** No email goes out here either. The console says "Risk detection limit reached" and may add **Couldn't check any sessions**. The limit resets at 12:00 AM UTC, and after that you can click **Run check** or let the daily check run. An administrator can select fewer agents so that checks stay under the limit.
- **The sessions predate our mail setup.** Anything a daily check found while the server had no `mail` settings will never be emailed about.
- **Someone dismissed the session.** It generates an email only if a later review flags it again.

When none of these applies and an email really was due, treat it as a delivery problem. Send a test email, then search the server log for `risk detection email` and `refused some addresses`.

You may also get a message that arrives correctly but has no link back to the console. The fix is to set `console.url` and apply the change.